The domain allowlist in Zoom Marketplace determines whether a Zoom App loads. The app's URL must be on it; otherwise Zoom shows a blank panel with no error. The zoom-apps-sdk skill in the partner-built Zoom plugin adds that `appssdk.zoom.us` and any CDN domains the app uses should be added as well. The list is edited in Marketplace from the app's Feature tab, under Zoom App, through Add Allow List.